A junior in-house lawyer finishes reading a page of counts and warnings about her team's cases and asks herself what to do with it all.

The `/portfolio-status` skill, part of the litigation-legal plugin in Anthropic's claude-for-legal repository, tells Claude to end the rollup with a next-steps decision tree, following the `## Outputs` part of the plugin's `CLAUDE.md` configuration. Five default branches form the starting point: draft the X, escalate, get more facts, watch and wait, and something else. Claude is told to customize these options to what the rollup just produced, since the defaults are "a starting point, not a lock-in." The choice is hers: "The tree is the output; the lawyer picks."

She may also see closing advice, one or two sentences on what to look at first. The skill says to include it only if something truly stands out and rules out boilerplate, so a quiet portfolio may come without it.